**Memory stopped syncing in my self-hosted Claude Managed Agents sandbox after a cleanup script wiped dotfiles. Why would that matter?**

The script most likely removed the marker file. Every memory store directory under `/mnt/memory/` contains a file named `.anthropic-memory-store`. `EnvironmentWorker`, the SDK worker (Python, TypeScript or Go) that downloads and syncs stores in self-hosted environments, won't sync a directory if that marker is missing or has been altered. Editing it has the same effect as deleting it.

For a store named "User Preferences", the file is `/mnt/memory/user-preferences/.anthropic-memory-store`. Exclude it from cleanup jobs and anything else that rewrites or deletes files in the sandbox, and leave it exactly as you find it.